Claude Security, running as a beta plugin in Claude Code, offers two scopes for a vulnerability scan. It can check a whole codebase, or it can check only the user's changes before they are committed. Anthropic's changelog entry of Jul 22, 2026 also says that the plugin works on any repository the user can clone.